Living many time zones away, Mei missed a call about organizing long lists of Model Context Protocol (MCP) tools. She wants to learn what was said, and she has a lengthy argument of her own that she was about to post as a string of chat messages.

Both needs lead to GitHub Discussions on the repository of the MCP Progressive Disclosure Working Group, modelcontextprotocol/progressive-disclosure-wg. Meeting notes from the group's synchronous calls are uploaded there for future reference, so she can catch up on the call. The group also prefers GitHub Discussions over prolonged Discord threads, so her long argument belongs there too. This preference sits under the group's principle of documenting discussions: it aims to record trade-offs and debates rather than dictate one specific implementation for organizing MCP primitives (Tools, Resources, Prompts, Tasks).